Before clicking **Create session** in the web console of a self-hosted Claude Managed Agents server, consider what will carry out the agent's tool calls. An agent made from **Blank agent** has built-in tools such as `bash`, and its first tool call stays waiting as long as nothing is there to execute it. The thing that executes it is a worker, so choose an environment being polled by one.